A freelance web developer has taken on a client who needs a full website: a custom look, some bespoke functionality, a small shop, and help getting it all live. She would rather have one add-on for Claude that spans the whole job than piece together separate tools for each stage.

Build with WordPress is meant for that kind of scope. It is a plugin listed in the Claude plugin marketplace on claude.com, and its listing describes its purpose this way: "Craft production-grade WordPress sites and applications." The stated coverage is "Everything from themes and plugins to commerce and deployment."

Those four areas line up with her client's list: a theme for the look, a plugin for the functionality, commerce for the shop and deployment for going live. She can find the listing at claude.com/marketplace/plugins/build-with-wordpress.